**I assumed JSON key order in my tool schemas was irrelevant. Can it really affect Claude's prompt cache?**

It can. Prompt caching on the Claude API depends on the start of the prompt being byte-for-byte identical, and a tool's `input_schema` JSON that is serialized non-deterministically makes the `tools` array differ from one turn to the next. Cache diagnostics, which compares a request with the previous one, labels this `tools_changed`.

Three other actions produce that label as well: adding a tool, removing a tool, or reordering the list between turns. The fix has two parts. Send the same tools in one fixed order on every turn, and serialize each schema deterministically, for example by sorting its keys.